**Tasks start on Windows, but every shell command fails**

*I'm new to this. Claude Desktop opens a task fine, then every command Claude runs fails, and there's a banner about a security policy. Is this only a third-party (3P) thing?*

It appears on both 3P and standard installs. On Windows, Claude Desktop shows **A Windows security policy is blocking Claude's workspace** when a user-rights policy stops Claude's virtual machine from starting. Your symptoms match: tasks start, but the shell commands that Claude runs in them fail. Advanced file analysis in Chat fails as well, because it uses the same virtual machine.

Click **Copy details** on the banner to copy a description of the error, which includes the code `0x80070569`. The fix is to change the policy so the virtual machine's account group has the **Log on as a service** right.